Halfway through a big batch of permit packets, the developer of a solar installer's back-office tool gets curious about the plan the agent is following and starts typing a message to ask for it.

Asking is the right method, but this is the wrong moment. With dynamic workflows in Claude Managed Agents (beta), the agent writes a workflow and starts a run from it, and the API never returns that workflow. The way to see it is to have the agent print it. That request is a paid turn in the session, so anyone doing it on another person's behalf should get their approval first.

It also belongs after the work is finished. Every run announced by `workflow_run.created` should have its `workflow_run.status_ended`, and the session should have sent `session.status_idle` with stop reason `end_turn`. What the agent prints is its own copy, not a record.